An organization wondering whether it must buy something extra before its developers can use Claude models from the terminal should first check which Enterprise plan it has. If the plan is new or self-serve, there is nothing more to buy: these plans have one seat type, the Enterprise seat, and Claude Code comes with every one. This doesn't hold for older Enterprise plans, where access depends on the kind of seat held.